**Permission mode in unified Claude**

**Permission mode** is the setting that controls when Claude asks you before it acts in the unified Claude experience, where chat and Claude Cowork share one conversation. It has two values.

**Auto.** Claude keeps working and doesn't stop to ask about each step. Automated safety checks run before it takes most actions. A connector tool, meaning a tool from an app you've connected, can run without asking even when it's set to **Needs approval**, unless a check flags the action. Auto can be the default on Pro, Max, Ultra, and Team plans, so look at the setting before you start.

**Manual.** Claude asks before it uses a new tool or opens a new site. Manual doesn't guarantee a prompt for everything, because connector tools you've set to **Always allow** can still run without asking. Enterprise plans default to Manual, except in the Cowork side panel in Chrome.

**Names.** The same modes carry longer labels in Cowork, the mobile apps, and admin settings. Auto appears as **Automatically approve**, and Manual appears as **Manually approve**.

**Where the control is.** On web or desktop, click **Manual** or **Auto** at the bottom of the message box. On iOS and Android, tap **+** and then **Permission**, which may be under **More**.

**Scope and persistence.** The mode covers the whole conversation, and you can change it at any time. A choice of Manual is remembered where you made it: if Manual was your last choice in a browser or app, new conversations there continue to start in Manual. If you have never chosen a mode, new conversations begin in the default.